An operations analyst at a retail company maintains a Python report of his organization's Claude rate limits. He labels each row from a hand-kept table keyed on `group_type`, and for each workspace he would like inherited limits to show up with their origin.

Two releases of the Anthropic Python SDK apply. Version 1.7.0 (2026-09-18) added `group`, which carries a `display_name`, to rate limits, and it deprecated `group_type`. He can take row labels from the `display_name` in `group` and stop building on the deprecated field.

Version 1.9.0 (2026-09-28) added `include_inherited` and `source` to workspace rate limits. These two additions were for workspace rate limits specifically, and they match the second half of his wish. Upgrading to 1.9.0 or later gives his report both sets of changes.